The `k12-lesson-plan-creation` skill, one of the agent skills in Anthropic's anthropics/k12-teacher-skills repository, sets a style for headings on science student pages. It tells Claude to write them in plain inquiry language and offers "What do you notice?" and "Investigation" as examples. Claude composes these headings directly in the document's sections.